A woman who runs a small escape room business checks her ticketing system many times a day and would like to simply ask it questions, the way she would ask a colleague at the front desk. Her system is quinbook, and the Claude marketplace lists a plugin for it called Quinbook. The listing describes the plugin as a way to "Talk to your quinbook ticketing system in plain language." It works by turning parts of quinbook into tools for Claude, meaning operations that Claude can call while it answers her. Those tools cover bookings, slots, the calendar, contacts, coupons, and cart/order operations. To set it up, she opens the Quinbook listing in the Claude marketplace and uses its Add to Claude button. After that, she phrases her questions about these areas in ordinary sentences.